"Not enough history" is what Claude is told to say, SKU by SKU, about a product that has fewer than 28 days of sales behind it. Such a product lacks a reliable 28-day velocity, which is the daily sales rate over the last 28 days, and stretching one week into a yearly figure is ruled out as a substitute. The rule is listed among the velocity distortions in the inventory-planner skill, part of Anthropic's small-business plugin.